Runners preparing for a city marathon ask about bib pickup, bag drop and cutoff times. The organizer's developer can't reduce those answers to IDs from a list, since runners expect readable sentences. Still, she doesn't want the Claude-based helper displaying anything that isn't in the official race guide.

For a product that replies in sentences, Anthropic's output guardrail is to use sources you control. It has two steps. First, have Claude answer only from the builder's own content, here the race guide. Second, use citations, the Claude API feature that ties a reply to the content it draws on, to check each reply against the guide before it's displayed. That enforced check on what runners see helps the offering count as non-promptable, a status that requires product-enforced limits. Citations can't be combined with structured outputs in one request.